**Q: Some Claude API calls in our `limited` sandbox are just housekeeping, like a setup script that stores a vault credential. The agent never looks at the output. Where should those live?**

Run them from your own machine, CI or servers. In the Claude Managed Agents (beta) migration, that is the destination for any call whose result the agent doesn't need during the session, that doesn't pass work between agents, and that doesn't come from a self-hosted worker. Calls that save vault credentials fall in this group.

A self-hosted worker has its own rule: run it on your own infrastructure. While relocating the vault script, don't archive or delete a vault or vault credential from the sandbox to replace it, because the old credential can't be used again once that call succeeds.